**`oidc.discovery_url` (Claude apps gateway)**

`discovery_url` makes the Claude apps gateway fetch the OpenID Connect discovery document from the URL you give, instead of deriving the location from `issuer`. It is an optional field in `gateway.yaml`, meant for identity providers behind a proxy that rewrites the issuer host. The URL's path must contain `/.well-known/`.

```yaml
oidc:
  issuer: https://idp.example.com
  discovery_url: https://proxy.example.com/.well-known/openid-configuration
```